A photo-library startup halted its cleanup agent halfway through a command that deleted the wrong folders. The session history marks that command as interrupted, and the developer assumes it is gone for good.

That assumption is unsafe on a self-hosted Claude Managed Agents server. Once the agent is unpaused and the session receives its next message, an interrupted tool call can run again, in a sandbox with the same `/workspace`. The deletion could therefore repeat against the same files.

Archiving the session prevents the repeated call. It has costs: archiving can't be undone, and the session can lose `/workspace` at the stack's next check, which can come at once. The developer should follow all the steps for stopping the sandbox, copy the files out, and then archive the session before unpausing the agent.